If Claude Code, running outside Claude Desktop, won't start on a computer that sets no provider, or the Claude for Microsoft 365 add-in can't connect, look at the provider saved in the Enterprise Admin Console. Both outcomes are expected when that provider is Claude Models on Google Cloud (Anthropic managed). Claude Code outside the desktop app relies on whatever provider and credentials the computer itself sets, and the add-in has no way to connect through this connection. An admin whose organization manages either product from the console should check this before saving the provider.